**Q: Anthropic API, Claude Code, `sonnet` alias. When did it go to Sonnet 5, and when to 5.5?**

On the Anthropic API, the `sonnet` alias changed to resolve to Sonnet 5 in Claude Code v2.1.197, and then to Sonnet 5.5 in v2.1.284. A release between those two therefore gave Sonnet 5 when you selected `sonnet`. Both changes applied to the Anthropic API, and other providers followed their own schedule: Google Cloud's Agent Platform and Microsoft Foundry, for example, moved `sonnet` to Sonnet 5.5 in v2.1.332. The alias changed again in v2.1.354, when it moved to Sonnet 5.6.